**Which credential should an agent use when working for an end customer?**

Pick one issued by the organization where the customer's user profile was created. A user profile is the Claude Platform record, identified by a `uprof_` ID, that separates one end customer's API traffic from everyone else's. When the Claude Agent SDK or Claude Code attaches that ID through the `anthropic-user-profile-id` custom header, the process should run on that organization's credential and not on a claude.ai login. This covers setups outside Amazon Bedrock, where the account team is the place to start instead.